Assembled, whose support product Assembled Assist relies on Claude, measures AI model performance with an evaluation system. Every support agent response goes through it, which creates a golden dataset, a reference set used for comparison. When agents modify AI-generated responses, the system analyzes those changes to continuously improve accuracy. Anthropic's case study of Assembled says this approach helped lift accuracy for one major customer from 62% to 90% across hundreds of categories.